**I'm leading our Claude rollout and assumed I'd have to build every team's workflows myself. What are "champions" for?**

You don't build them all. Champions are enthusiastic adopters who help drive peer adoption across their teams. They take part in your pilot if you run one, test workflows, demo at workshops, maintain plugins (installable packages of skills and connectors) and push adoption within their departments. Champions and power users are the people who build workflows for their own teams. As an admin, AI CoE leader, transformation team member or department lead responsible for making Claude work across the organization, your job is strategy, champion selection and enablement.